Push-based and pull-based are the names of the two architectures for placing a Claude ticket routing script inside a wider customer support workflow. Such a script uses Claude to classify the intent of each support ticket so that the ticket can be routed. Proper integration means deciding how it fits the architecture of your greater ticket routing system. In the push-based design, the ticket system triggers your code with a webhook event. In the pull-based design, your code fetches the latest tickets on a schedule.